**`invalid_grant` in Claude connector refresh responses**

`invalid_grant` is the RFC 6749-compliant error code that a connector's OAuth token endpoint should return when Claude presents a refresh token that is no longer valid. Using it is one of the steps for avoiding refresh failures on a remote MCP server connected to Claude. Neither `invalid_request` nor a custom error code of the service's own design is the right response for this situation.